A request can arrive at `api.anthropic.com` although the developer passed or activated `cma-server`, the `ant` CLI profile that terminal login creates for a self-hosted Claude Managed Agents server. The destination is only part of the problem, because keys, secrets and any other data inside the request travel with it. This can happen when one environment variable is missing from the terminal. That variable is `ANTHROPIC_BASE_URL`, and its value must be the URL used at login, for example through `export ANTHROPIC_BASE_URL=https://cma.example.com`.